A ticket history shows that work moved or carried over, while the explanation tends to sit in the team's chat. Either record alone tells only part of what happened in a sprint. For that reason, a retro prompt in Claude Cowork points at both the closed Linear cycle, which supplies the what, and the Slack channels, which supply the why. The technique is to combine complementary sources.